**My understanding is that someone using LawVu through Claude only gets at the records they could already open in LawVu. Have I got that right?**

That matches what LawVu says. Its Claude marketplace listing states that access "is scoped to each user's own permissions and record access in LawVu and provides a full audit trail." So the permissions and record access that a person holds in LawVu, the platform for in-house corporate legal teams, set the limits of what Claude can reach for that person. The full audit trail is the second part of LawVu's claim about the connection, which covers both retrieving matters and contracts and actions such as creating matters or tasks.